Amara, a freelance illustrator, has a developer friend building her an agent that submits artwork to gallery portals. Each portal has a field for attaching images, and the friend needs to know what the call to fill it must contain.

In the Claude Messages API browser toolset, `file_upload` sets the value of a file-input element to one or more files. Two rules apply. First, the `target` must be an element reference, a `BrowserRefTarget` obtained from an earlier `read_page` or `find` result; a pixel coordinate is not accepted. Second, at least one of `paths` or `document_ids` is required, so a call naming only the target is incomplete.

```json
{
  "target": { "type": "ref", "ref": "ref_7" },
  "paths": ["/art/harbor.png", "/art/lighthouse.png"]
}
```

Here `paths` lists files on the browser executor's filesystem. Amara's two pieces go into the same field in one call.